**How long to let a slow SSH connection wait in Claude Desktop**

Thirty seconds is Claude Desktop's default `ssh` timeout, so a remote machine that responds more slowly needs a limit longer than its response time. Connections through an intermediate jump host or a `ProxyCommand` need over 90 seconds, plus however long the jump host waits on you, for instance while you approve on your phone. After a message such as `Connecting to <host> timed out`, put the chosen value in `ConnectTimeout` in `~/.ssh/config`. No value extends the 75-second maximum for a phone approval that the remote machine itself requests.